Lucía, a technical writer, asked Claude at claude.ai/code to update the code samples across a docs repository. The branch has arrived, two samples look wrong, and she assumes she must open a new request and explain everything again.

A Claude Code cloud session makes that unnecessary. Once Claude pushes its branch to GitHub, she can review the diff, leave inline comments on the two samples, or send another message to keep the work going. When the result looks right, she creates a PR. PR creation and further edits all happen within the same conversation. She also has a choice while Claude is still working: she can watch and steer throughout, or step away and return when it is done. Cloud sessions come with Pro, Max, Ultra, and Team plans and with Enterprise seats that include Claude Code.